Kenji runs the OpenTelemetry Collector for his company, where Claude Code exports with `OTEL_LOG_USER_PROMPTS=1`. One destination is a general dashboard that has no use for what people typed. He wrote a rule deleting `prompt`, yet the wording still arrives.

Claude Code's `user_prompt` events carry the text twice, in `prompt` and in `prompt_text`. An `attributes` processor in the Collector removes both:

```yaml
processors:
  attributes/drop-prompt-text:
    actions:
      - key: prompt
        action: delete
      - key: prompt_text
        action: delete
```

Defining the processor isn't enough, because it deletes the attributes only in pipelines that list it. Kenji adds `attributes/drop-prompt-text` to the pipeline feeding the dashboard. If tracing is on, the `claude_code.interaction` span holds the prompt separately in an attribute named `user_prompt`, which these two keys don't match.